**A connection refused on a work laptop**

Gabriel, a developer at a large logistics company, added a browser-control tool to Claude Code on his work machine. It wouldn't connect, so he retyped the command twice and restarted his terminal.

Retyping doesn't address the cause. The tool comes from an MCP (Model Context Protocol) server, and the `claude mcp list` command, which shows each configured server's status, reported:

```text
✘ Blocked by enterprise managed policy
```

One of his organization's policies blocks this server, so Claude Code won't connect to it. The cross symbol also appears in `✘ Failed to connect`, where the server didn't respond, and in `✘ Connection error`, where the attempt threw an error. The words after the symbol tell the three cases apart. For a policy block, Gabriel should ask his administrator which policy applies.